An automation engineer parses free-text answers from several agents with fragile string matching, then pays for another model call just to decide which answers need a second look.

Claude Code dynamic workflows remove both workarounds. A workflow is a JavaScript script that Claude writes, and it spawns each subagent with `agent(prompt, options)`. The options can include a JSON `schema`, which forces that agent to return structured output, such as a fact-check verdict. The results land in script variables.

Between phases, ordinary JavaScript does the filtering, deduplication, merging and looping. In the Claude Cookbook fact-check example, the script sends only the "confirmed" verdicts on to skeptic agents, and that routing costs zero tokens because no model is involved. The engineer asks in the prompt for verdicts "as structured output" and for a skeptic per confirmed verdict, then reads the script to see the `schema` option and the routing logic.